**128,000 tokens, streamed**

Two request choices go together when Claude Opus 5.6 works as a coding agent: a token ceiling of 128,000 and a streamed response. The ceiling is that high because unreturned thinking still uses up the allowance, so a smaller number risks cutting off a long turn even if little text has appeared. The ceiling is the `max_tokens` parameter, which the C# and Go SDKs spell `MaxTokens` and the Java and PHP SDKs spell `maxTokens`.